"Measured as that exact configuration" is the test that a stack of changes must pass in a measured latency search on a Claude API workload. A stack is several latency changes running together. Their separately measured effects cannot be summed into a claim, and the stack counts only once it has been run and measured as a whole. Models are treated with similar caution: a change measured on one Claude model provides only an estimate of its effect on another, which is why combinations are run on each configuration carried forward.